**Memo to a project lead: what our PDF archive will cost to send to Claude**

You asked whether the Claude API adds a surcharge for PDFs. It does not. PDF input is billed at standard API pricing, and there are no additional PDF fees, so the budgeting question is how many tokens our files consume.

That number has two drivers, the total amount of extracted text and the page count. Each page contributes text tokens, and it also contributes image tokens for a picture of the page. For the text part, the typical figure is 1,500–3,000 tokens per page, depending on how dense the content is.

Applied to a 12-page newsletter from the archive, the text portion would typically land between 18,000 and 36,000 tokens. Image tokens for the twelve pages come on top of that. The range is wide, and our archive mixes sparse flyers with tightly packed reports, so I would not set a budget from it alone. The platform's token counting feature can estimate the cost of a specific PDF. I propose running it on a sample of each document type that we plan to send to `claude-opus-5-6`.

Please also allow time for preparing files, because condition affects the results. The recommended practices are standard fonts, text that is clear and legible, and pages rotated upright. Large PDFs should be split into chunks when needed. Our longest reports are candidates for splitting: a dense PDF can fill the context window before it reaches the page limit, and requests with large PDFs can fail before that limit even when the Files API is used.